**Code Simplifier: an agent for cleaning up recent code**

Code Simplifier is a plugin listed in the Claude plugin marketplace on claude.com, where its listing showed 346,763 installs. The listing describes it as an autonomous agent that refines and simplifies code with three goals: clarity, consistency and maintainability. One condition applies to all of that work, which is that the original functionality and behavior are preserved. The agent changes how code is written and leaves what the code does intact.

Its attention goes to recently modified code sections. Within those sections the improvements are targeted, and the agent makes them proactively, meaning that it takes up recently changed code on its own initiative.

According to the listing, Code Simplifier makes four kinds of change:

1. It reduces nesting depth, the number of levels at which blocks of code sit inside one another.
2. It eliminates redundant code.
3. It improves the naming of variables and functions.
4. It replaces nested ternaries with clearer conditional structures, such as switch statements.

The last item involves two terms. A ternary is a compact expression that picks one of two values depending on a condition, and a nested ternary places one such expression inside another. A switch statement lists its cases separately. The listing gives the switch statement as an example of a clearer structure and does not call it the only replacement.